**Q: Do I still have to parse `mcp__server__tool` strings myself to chart Claude Code tool calls per MCP server?**

Not on Claude Code v2.1.300 or later. In its OpenTelemetry traces (beta), the `claude_code.tool` span already splits the name for you. For a tool named in the form `mcp__<server>__<tool>`, the attribute `anthropic.mcp.server.name` holds the `<server>` part and `gen_ai.tool.name` holds the `<tool>` part. Group by `anthropic.mcp.server.name` to get a per-server chart.

For tools that aren't MCP (Model Context Protocol) tools, such as Bash or Read, `gen_ai.tool.name` simply has the same value as `tool_name`. Versions earlier than v2.1.300 don't send these two attributes, so spans from those installations won't have them.